**Troubleshooting Grant Charts in Claude.ai**

The entries below concern the chart of grant options that Claude draws as part of its reply in a Claude.ai chat, where each dot is one grant.

**You are unsure whether the success rates can be trusted.**
Check whether you attached a spreadsheet. If you did not, Claude supplied the numbers itself. Those success rates are roughly right for major federal mechanisms, and less certain for foundations that do not publish theirs. Treat the chart as showing the shape of the decision, and verify any individual dot on the program's own page before you write the application.

**The tradeoff you care about is not visible.**
Look at how the prompt was worded. State the tension directly, as in "long shots for big money versus safer bets." A prompt that names the competing pulls is what gets a spatial tradeoff with every dimension in view.

**The chart shows a grant you have already sent in.**
Tell Claude what changed and ask for a redraw:

> I submitted the R03 yesterday. Redraw with that one marked as in-progress and re-rank what's left.

Claude moves the submitted grant to in-progress and re-ranks the dots that remain.

**You cannot find a way to keep the chart.**
The options appear on hover. Place the pointer over the chart, then either copy an image of it or save it as an Artifact.